A developer whose Zoom Cobrowse integration is failing can rule out the most common causes quickly before committing to deep debugging. The checklist written for that first pass sits in the anthropics/knowledge-work-plugins repository on GitHub, inside the partner-built Zoom plugin for Claude, under the `cobrowse-sdk` skill. It is stored as `RUNBOOK.md` and titled Cobrowse 5-Minute Preflight Runbook.